Stray fragments such as "Hi" keep appearing in a wedding-planning chat's logs after every restart. They come from a startup call that loads the vendor catalog by requesting the shortest possible reply and throwing it away.

That call is the older way to pre-warm the Claude API prompt cache, a `max_tokens: 1` request. `max_tokens: 0` replaces it. The API processes the prompt, writes the cache at the `cache_control` breakpoint and returns `content: []` with `stop_reason: "max_tokens"`. There is no single-token reply to discard, no output tokens are billed, and the call's purpose is unambiguous. The normal cache-write charge on `cache_creation_input_tokens` still applies. Before switching, confirm that the call avoids streaming, `thinking.type: "enabled"`, `output_config.format`, forced `tool_choice` and Message Batches, all rejected with `max_tokens: 0`.

```python
# Python SDK; thinking and effort copied from real traffic
client.messages.create(
    model="claude-opus-5-6",
    max_tokens=0,   # was 1
    thinking={"type": "adaptive"},
    output_config={"effort": "high"},
    system=[{
        "type": "text",
        "text": VENDOR_CATALOG,
        "cache_control": {"type": "ephemeral"},
    }],
    messages=[{"role": "user", "content": "warmup"}],
)
```